# Refactoring: two near-identical helpers become one (Claude Files API, Ruby)

A support tool written with the Anthropic Ruby SDK attaches uploaded files to Claude Messages API requests. It grew one method for screenshots and another for text transcripts.

**Before**

```ruby
def image_block(file)
  { type: "image", source: { type: "file", file_id: file.id } }
end

def document_block(file)
  { type: "document", source: { type: "file", file_id: file.id } }
end
```

Laid side by side, the two hashes disagree in one value. A Files API reference to an image and a reference to a document, such as a PDF, differ only in the block's outer `type`. The `source` has the same shape in both: its own `type` is `"file"`, and `file_id` holds the `id` of the object that came back from `client.files.upload`.

**After**

```ruby
def file_block(file, kind) # kind is "document" or "image"
  { type: kind, source: { type: "file", file_id: file.id } }
end
```

**Using it with a transcript held in memory**

The tool builds each transcript as a Ruby string. Content of that kind goes to `Anthropic::FilePart.new` as the first argument, with its name supplied through `filename:`.

```ruby
file = client.files.upload(
  file: Anthropic::FilePart.new(transcript, filename: "notes.txt", content_type: "text/plain")
)

client.messages.create(
  model: :"claude-opus-5-6",
  max_tokens: 16000,
  messages: [{
    role: "user",
    content: [
      file_block(file, "document"),
      { type: "text", text: "Summarize this document." }
    ]
  }]
)
```

For an uploaded screenshot, the call site passes `"image"` as `kind` and adjusts the wording of the text block. The helper expects the uploaded file object, since it reads `file.id` itself. All of this runs on SDK 1.64.0 or later.